**The zoom-rtms and webhooks skills**

`zoom-rtms` and `webhooks` are the two skills that the Zoom plugin's Real-Time Media Streams use case marks as needed. The first is the primary skill and holds the comprehensive documentation for RTMS (Realtime Media Streams), Zoom's WebSocket access to live meeting media. The second covers receiving the RTMS start and stop events. The use-case page belongs to the Zoom plugin for Claude in Anthropic's knowledge-work-plugins repository.